**The preserved thinking diagnosis came back with pattern `unknown`. Not very helpful! Is there anything I can act on?**

Read the kind next to it. On the Claude API, preserved thinking verifies replayed `thinking` blocks against earlier history, and `unknown` with kind `blocks_removed` or `blocks_replaced` means either that the history was shortened in a way the API has no more specific name for, or that several edits happened together.

Treat it as a truncation or compaction problem. Compare the two requests to see which messages were removed or replaced, and inspect sliding windows and summarize-then-keep-tail code. The same fixes apply, including server-side compaction or context editing, simple compaction (a summary plus the new turn, nothing older), or a deterministic, recorded strip of the retained turns' thinking.